Halfway through an afternoon of refactoring, a backend developer finds that his open Claude Code session has stopped getting answers. He tries signing in again, and that is refused as well.

Both refusals can have one cause. Suppose a source of managed settings, the policies his organization deploys to Claude Code, exists but can't be read, for a reason such as an I/O error, and no other admin source supplies a policy. In that state Claude Code blocks more than startup. It also refuses sign-in flows, API requests from a session that is already running, and the `claude gateway` server.

These refusals use a variant of the `Unable to read managed policy settings.` first line that names `allowedProviders`, the managed list of permitted API providers. Since he doesn't administer the machine, he retries if the message mentions a timeout and otherwise sends it to his administrator.